**No Intune here. How do I provision the Claude Desktop `.msix` for all users?**

With any other software-distribution tool, run `Add-AppxProvisionedPackage` on each Windows device, replacing the placeholder with the location of the Claude Desktop package:

```powershell
Add-AppxProvisionedPackage -Online -PackagePath <path to .msix> -SkipLicense
```

The command has to run from the system account or from an elevated PowerShell session, because installing the `.msix` package requires administrator rights. This is the non-Intune route for deploying Claude Desktop on third-party (3P), the standard app plus a managed configuration that activates third-party inference mode. It provisions the package for all users of the device, and they get the app after their next Windows sign-in.